To let Claude pause during a slow nutrition-label audit, a recipe app's developer defined a custom `sleep` tool with a hand-written schema. Async tools on the Claude Messages API have a wait tool for this purpose, available on models that support async tools. It is declared as an entry in the `tools` array with the type `wait_20261101` and the name `wait`:

```python
MAX_WAIT_SECONDS = 600

tools = [
    # the app's own tools go here
    {"type": "wait_20261101", "name": "wait", "max_wait_seconds": MAX_WAIT_SECONDS},
]
```

Anthropic's async tool loop tutorial places this entry last and gives `max_wait_seconds` the value 600. The app's own loop answers Claude's calls to `wait`, and it calls the Messages API directly because the SDK's tool runner doesn't support async tools.